**Q: If we move our Zoom integration from webhooks to WebSockets, we keep the same set of events, right?**

Right, according to the "Retrieve Meeting Details and Subscribe to Events" guide that ships with the partner-built Zoom plugin for Claude. It says Zoom webhooks, which reach your server over HTTP, deliver meeting lifecycle events: started, ended, participant_joined/left and recording_completed. Zoom WebSockets deliver the same events as webhooks, but with lower latency. In the guide's comparison, webhooks are rated medium latency and WebSockets low. Both are account-level, so either way your handler filters the events by meeting ID.